`effortLevel: null` and `ultracode: null` reset session state when passed to the TypeScript Agent SDK's `applyFlagSettings()` (streaming input mode only). The first returns the session to the model's default effort level, not to the `effort` option of `query()` or an `effortLevel` from a settings file. The second turns ultracode off, as `false` does, without restoring a settings-file value. The effort level then stays as it is unless the same call includes `effortLevel`.

```typescript
// q is the Query object returned by query()
await q.applyFlagSettings({ ultracode: null, effortLevel: null });
```